**Choosing the right control for passing skills between users**

Members of a Claude Team or Enterprise organization can distribute a skill or plugin they built in three ways, each with its own control. Adding it to the organization library depends on the Publishing setting. Handing it to named coworkers, or to a whole group at once, puts it under "Shared with you" in each recipient's skills list. Those two routes are switched independently: individual colleagues by the Skill sharing toggle, and whole groups by the Share with groups toggle.